Ines, a structural biologist, likes working with Claude in a chat but notices that she sits at the keyboard for every turn. When she walks over to the bench, the work stops.

AI Fluency for Scientists (beta), a Claude Academy course, names the reason: in a chat you direct every step, so the AI saves you time only while you are there. The part of the course called "Learn to work agentically" shows how to hand over a whole workflow, and how to know whether you can trust the result.

By the end of that part, Ines will have two things. One is a tested skill that does part of her work the way she would. The other is an agent that reports on her field every week.